**`serverCertSecret` is in our values. Can I still delete the CA and rerun setup?**

*Claude Enterprise MCP tunnel on Helm. The delete-then-setup method looks like the shortest route to a new CA.*

Don't use it on this install. Deleting the stored certificate authority (CA) and running setup again is the procedure called "Replace the CA that setup created", and it applies only when you supplied no certificate. Helm values that set `serverCertSecret` call for "Replace the CA of your server certificate", and values that set `caSecret` call for "Replace your own CA".

For installs that do qualify, with neither value set, the work happens in the cluster. On Docker Compose, it happens on the first host. Deleting the stored CA can't be undone, so confirm the mode beforehand.